**Q: My cleanup job deletes invites fine, so I figured organization service accounts have a `delete` too. Is that right for the Anthropic Rust SDK?**

No. Invites do have a `delete` method, but `client.beta().organization().service_accounts()` does not. Organization service accounts are archived rather than deleted. Call `archive(ServiceAccountArchiveParams)`, which sends `POST /v1/organizations/service_accounts/{service_account_id}/archive`. Awaiting it returns a `BetaServiceAccount`, the same type that `create`, `retrieve` and `update` return on this resource. Like the other organization administration methods, it belongs to the SDK's beta namespace.

```rust
// params: ServiceAccountArchiveParams -> BetaServiceAccount
client.beta().organization().service_accounts().archive(params).await
```